**Checking a tool against a wish list**

An operations manager at a wealth management firm has collected requests from the advisors. Some want help with estate reviews, one wants tax reporting, and another wants help with clients' trust paperwork. She needs to know which of these a single add-on for Claude could cover.

The Wealth.com plugin's page in the Claude marketplace names six key capabilities:

1. Client lookup
2. Estate snapshots
3. Risk analysis
4. Executive summaries
5. Annual Tax Lookback reports
6. Document intelligence

Document intelligence applies to four kinds of paperwork: wills, trusts, tax returns and statements. Matching these to her list, the manager finds estate snapshots and risk analysis for the reviews, Annual Tax Lookback reports for the tax request, and document intelligence for the trust paperwork.